A `toolResult` is the message part that reports the outcome of one tool run to Claude on Amazon Bedrock. It carries three items. The tool use ID matches the ID of the original request that Claude made. The output is whatever the tool actually produced when the server ran it. The status indicates whether the run was a success or an error. For the `get_current_datetime` tool in the Claude Academy Bedrock course, the output was "2025-04-03 12:54:00" and the status was "success".